**How do I find out which Claude Haiku 5.5 refusals my SDK retries?**

*We stream with Claude Haiku 5.5 and rely on the SDK to try a second model when a response is declined. Can I count on that every time, and where's the exact list?*

Not every time. Client-side fallback, the SDK's retry of a refused request on another model, covers only some of the refusals that occur in a stream when the model is Claude Haiku 5.5. The Client-side fallback reference gives the retried refusals for each SDK, so read the entry for the one you use.

Server-side fallback, which retries inside the API, can't fill the gap, as it isn't available on Claude Haiku 5.5. Keep a check for `stop_reason` `"refusal"` at the end of each Messages API stream.